`MessageParam` fails instance checks in both the PHP and Ruby SDKs for Claude API version `2026-10-21`, where it is a union with one class per role. PHP evaluates `instanceof MessageParam` as false, and Ruby SDK v2 returns `false` from `message.is_a?(Anthropic::MessageParam)`. Ruby keeps two forms that match: a `when Anthropic::MessageParam` branch and `grep`.

```ruby
typed = messages.grep(Anthropic::MessageParam)
```